A human resources director at a publishing house ran training sessions on new AI agents, yet within weeks staff had drifted back to their old routines. Deloitte described this failure in Anthropic's 2026 State of AI Agents report, saying enterprise AI programs succeed only if employees adopt new processes without regressing to old behaviors. Training people to use new tools is not enough in Deloitte's view. Organizations need clear communication about how working with agents improves outcomes and enhances the workplace experience, and they need to upskill the workforce and incentivize participation in transformed ways of working. Agent deployment and human behavior change need to happen in tandem. As organizations unify their IT estate, Deloitte said, they will also need to unify their workforce behind the transformation, "generating buy-in and enthusiasm rather than skepticism and reluctance."